An agent running in a self-hosted environment on Google Cloud's Anthropic-managed offering can't draw on a memory store. Memory stores are the beta Claude Managed Agents mechanism for keeping information across sessions, which otherwise start with a fresh context by default. Model coverage isn't the obstacle, as the feature spans all models there. The gap is that Claude Models on Google Cloud (Anthropic managed) doesn't support memory stores for sessions on self-hosted environments.